The session resource in Claude Managed Agents (beta, on the Claude API and Claude Platform on AWS) is stateful. One consequence concerns retention: the transcript of a session persists, and it remains until the developer deletes it. This behavior is stated alongside the product's zero data retention (ZDR) status, which is "Not eligible" except for self-hosted Managed Agents under Legacy ZDR.